A lone "Another organization's External Storage" failure in **Test setup** signals a conflict around your Enterprise Frontier Safeguards (beta) bucket on Amazon S3. Either another Anthropic organization has used part of this setup, or a different AWS account is using the bucket name. Storage destinations that belonged to a deleted organization can count as well. Prior use of your AWS account by another organization doesn't force you to leave that account. Confirm that the file you deployed is the one the **Connect storage** dialog gives you for this bucket, and test again.